**Q: New to this. I already have AWS credentials set up, so why does Claude Platform on AWS want a workspace ID as well? What is it for?**

The workspace ID routes your requests to your Claude workspace. AWS credentials do a different job: the client uses them to sign requests with SigV4, the AWS request-signing scheme. Having credentials therefore doesn't replace the workspace ID, which is required on Claude Platform on AWS and has no default value.

Set it in the `ANTHROPIC_AWS_WORKSPACE_ID` environment variable, or hand it to the client's constructor. In the PHP SDK the argument is `workspaceId`:

```php
$client = new Anthropic\Aws\Client(awsRegion: '...', workspaceId: '...');
```

The AWS region shown beside it is the other required value.